`lookup_customer` is the tool that the support agent calls to see a customer's account in the customer-support breakout of Anthropic's agent-sdk-workshop repository. The system prompt instruction "Look up the customer" is what prompts the call. For ticket T-1050, a refund request over an alleged duplicate charge, the tool shows:

```
status: past_due
```

That status is the first clue that both $149 charges are legitimate. Under the breakout's lazy prompt, which lacks the instruction, the agent typically never looks up the account.